Guessing short struct names has produced only compile errors for a developer of a genealogy app in Go. The app should let Claude retrieve archive pages and remember details about a family.

The Anthropic Go SDK names its Anthropic-defined tool structs by a pattern: a version suffix follows the tool's name, and `Param` ends it. The two that this app needs are `WebFetchTool20260318Param` for web fetch and `MemoryTool20250818Param` for the memory tool. Other tools follow the same form, such as `WebSearchTool20260318Param`, `ToolBash20250124Param` and `ToolTextEditor20250728Param`.

```go
fetch := anthropic.WebFetchTool20260318Param{}
memory := anthropic.MemoryTool20250818Param{}
```

Empty literals work because `Name` and `Type` are `constant.*` types with a zero value that marshals correctly; only the tool-search params need `Type` set. Each struct is wrapped in a `ToolUnionParam`, through the matching `Of*` field, for the request's `Tools:` slice.